Before any data is loaded, the Python notebook environment for the Claude and MongoDB chatbot needs a MongoDB toolkit, a dataset library, a data analysis library, Anthropic's library for Claude and a client for VoyageAI embeddings. The Claude Cookbook's tutorial on retrieval-augmented generation (RAG) with MongoDB, dated March 6, 2024, gets all five from a single notebook cell that uses `%pip`:

```python
%pip install pymongo datasets pandas anthropic voyageai
```